The string `claude-fable-5-2` names Claude Fable 5.2 unchanged on the Claude API and on both Google Cloud offerings, Google managed and Anthropic managed, and the other latest models carry their Claude API IDs over in the same way. One AWS route does likewise: it skips Bedrock-style IDs and accepts Claude API model IDs, in dateless form whenever the Claude API has an alias. That route is Claude Platform on AWS.